"It's still broken" is all that a cinema chain's developer has typed so far. The showtime scheduling tool stays unreachable from Claude even after the recommended fix, and the developer wonders what else to include.

When a fix for an MCP (Model Context Protocol) tunnel in Claude Enterprise doesn't work, send the Anthropic account team four things: the tunnel's ID and domain, the time of the failure, the output of the tunnel client's `doctor` command, and the log lines. Review those lines first, since logs can hold sensitive data.

On a Helm install named `mcp-tunnel`, this command produces the `doctor` output:

```bash
kubectl -n mcp-tunnel exec <pod> -c tunnel-client -- \
  /tunnel-client doctor --config /etc/tunnel-client/config/tunnel-client-config.yaml
```

Replace `<pod>` with a pod that isn't Ready. If the install has another name, use that name in place of `mcp-tunnel`.